**Surely a `tool_result` has to travel with the `tool_use` it answers? Sending the result alone on a Claude message thread feels wrong.**

The `tool_use` is already there. With message threads, a beta of the Messages API, the server stored Claude's previous response as part of the thread. Your continue request therefore usually opens with a `user` message containing the `tool_result` blocks that answer that response's `tool_use`. In a plain chat, it usually opens with the user's next turn. Stateless code puts Claude's previous response back at the front, but a continue request that starts that way returns an error, since the thread has that message already. Record Claude's reply in your own copy of the conversation, and leave it out of the continue request.